A monitoring script at an online retailer uses a shared HTTP wrapper that adds a cache-busting timestamp to every URL. Pointed at the company's Claude security control results, the script gets a 400 on each run.

The Compliance API's Security posture results endpoint accepts no query parameters at all, and a request with any query parameter returns 400. The wrapper's harmless-looking addition is enough to cause the error, as a filter or page-size parameter would be. A second cause of the same status is a missing `anthropic-version` header, which is required.

A valid request has a bare path and includes the version header:

```bash
curl --fail-with-body -sS \
  "https://api.anthropic.com/v1/compliance/organizations/91012d09-e48b-438e-a489-1bebfd8fa6f9/security_posture" \
  -H "x-api-key: $ANTHROPIC_COMPLIANCE_ACCESS_KEY" \
  -H "anthropic-version: 2026-10-21"
```

If the script wants only some controls, it filters the returned `controls` array after the response arrives.